# Locating **Maximum content size in MB**

**Maximum content size in MB** is the Claude Console field that changes the OpenTelemetry content limit for a destination, where the Claude API delivers its traces. It sits under **Advanced** in the **Traces** section. When adding the destination, first set **Span content** to **Full content**, the mode that includes prompts and responses, and then enter the size in this field.